At a building supplies wholesaler, a developer wrote a shortcut that scans the operator's messages for the word "approved" and then pushes the assistant's price edit live. She wants something sturdier.

The merchant agent in Claude for commerce, Anthropic's open-source reference blueprint for commerce agents, takes sign-off out of the chat altogether. The agent only stages changes, meaning it records proposals that wait for a person. How that person approves depends on the runtime:

- On the Messages API path, the operator presses a button in the merchant portal.
- On the Claude Agent SDK path, the operator answers a confirmation prompt in the console.
- On Claude Managed Agents, the apply tool carries an always-ask permission policy.

Under this design her keyword trick disappears. An operator who types "approved" into the conversation has approved nothing, and the edit stays unapplied until someone uses the mechanism for that runtime.